A user's existing access controls are respected when Claude works with that user's Dropbox DocSend data, according to the Claude marketplace listing for the integration. Within those controls, Claude can handle the authorized Spaces (the DocSend objects that hold content, folders, groups and links), as well as content, links, permissions and engagement data. The integration that provides this is the DocSend connector.